**When is the user-filtered chat list the right form?**

*Chatty question, sorry: I get that the Compliance API lists everything by default, so why would anyone narrow it?*

It fits cases centered on particular people, such as a legal hold on named custodians. Pass between 1 and 10 `user_ids[]` values, taken from List organization users:

```bash
curl --fail-with-body -sS -G \
  "https://api.anthropic.com/v1/compliance/apps/chats" \
  -H "x-api-key: $ANTHROPIC_COMPLIANCE_ACCESS_KEY" \
  -H "anthropic-version: 2026-10-21" \
  --data-urlencode "user_ids[]=user_01WxYzAbCdEfGhJkMnPqRsTu" \
  --data-urlencode "created_at.gte=2025-06-01T00:00:00Z" \
  --data-urlencode "limit=100"
```

This form has abilities that the organization-wide one lacks: it pages with `before_id` as well as `after_id`, and it alone accepts `project_ids[]`. The trade-off is sorting. Results are always ordered by `created_at`, and `order_by=updated_at` returns a 400 error. The endpoint is for Claude Enterprise organizations.